A press was scheduled to run yesterday, but no output figures came through for it. The operations director worries that a zero for that press will drag down the plant average she is about to present.

Anthropic's Claude for Manufacturing plugin handles this in its `daily-production-report` skill. OEE there is reported with three components: availability, performance and quality. An asset that is in the plan but has no output data is treated as unreported, "not 0% OEE." The skill tells Claude to do three things: name the asset, exclude it from averages, and say that it did so.

The floor view, a schematic showing each machine's figures where it sits, follows the same principle, since no data is drawn grey and never as 0%. The director gets averages without the press, along with a note explaining the exclusion.